Resumable Messages is an optional beta feature of the Claude Messages API, identified by the beta header `resumption-2026-10-08`. A request that enables it can pause, with or without streaming, at `max_tokens` or at the server timeout, and the developer can then resume the turn. When resuming is possible, the paused response carries a resumption token in `stop_details.resumption`:

```json
{"type": "available", "token": "..."}
```

New types can be added to this field, so application code should check specifically for `available`. The feature is in beta on the Claude API, Amazon Bedrock, Claude Platform on AWS, Google Cloud and Microsoft Foundry. It is not available in AWS GovCloud on Amazon Bedrock.